# How to set up Python for the Anthropic API in a Jupyter notebook

These steps prepare a notebook the way the Claude Academy course "Building with the Claude API" does, so that Python code can send prompts to Claude through the Anthropic API.

**1. Install two packages.** Run this in a notebook cell:

```bash
%pip install "anthropic<1" python-dotenv
```

The first package is the Anthropic Python SDK, pinned to a release below version 1. The second, python-dotenv, loads environment variables from a file.

**2. Put the API key in a `.env` file.** Create the file in the same directory as the notebook and give it this line, with your own key between the quotes:

```bash
ANTHROPIC_API_KEY="your-api-key-here"
```

Storing the key here keeps it out of your code and prevents you from committing it to version control by accident. Always add `.env` to your `.gitignore` file as well.

**3. Load the variables and create the client.** The client is the object through which you make API requests.

```python
from dotenv import load_dotenv
load_dotenv()

from anthropic import Anthropic

client = Anthropic()
model = "claude-haiku-4-5"
```

The call to `load_dotenv()` comes first, and `Anthropic()` then builds the client. The key itself appears nowhere in the cell.

**4. Leave the model and the package version alone while you follow the course.** Stay on `claude-haiku-4-5` and `anthropic<1` from the first lesson to the last. Later lessons teach settings such as temperature and prefilled assistant messages, and newer models and newer package versions reject those settings.